**Where `/loop` tasks run in Claude Code**

`/loop` is the Claude Code command that repeats a prompt within a session, and its tasks run on your machine. Two things must hold for them to run: the machine is on, and a session is open. These tasks can access local files. They have no separate MCP or permission setup, since both the MCP servers and the permission prompts are inherited from the session. The minimum interval is 1 minute.